**Returning to EFS setup after a wait**

Anthropic's check of saved buckets and keys usually takes about half an hour during Enterprise Frontier Safeguards (EFS, beta) setup on Google Cloud. If the call that retrieves the settings afterward comes back with a 401 error, renew the credential. The admin access token printed by the `ant` CLI is short-lived, and a fresh one comes from repeating the export:

```bash
export ANTHROPIC_AUTH_TOKEN=$(ant auth print-credentials --profile admin --access-token)
```